A startup engineer builds a desktop client on an MCP SDK and wants to try the next Model Context Protocol specification early enough that the bugs he finds can still be fixed through normal review.

The SDK beta milestone in SEP-3398, an MCP process proposal accepted 2026-10-14, is his opening. SDKs in Tier 1 of the MCP SDK tiering policy publish beta versions 1.5 months before a specification release, supporting the scope that was frozen for that release. Hard freeze, after which specification changes need emergency approval, comes 1 month before release, so client and server developers get half a month to report issues. The beta release notes tell him which specification release the beta targets, what functionality is available, which gaps are already known, and where to send feedback. He should read the known gaps first, then report through the named channel.